**`$.session.waitUntil`**

`$.session.waitUntil` is a call with which a mod (plugin code extending Claude Code) registers work to be waited for at exit. It applies to `claude -p` and SDK runs, which wait up to 30 seconds for that work. Claude Code 2.1.333 added the call on November 30, 2026.